The Zoom Server-to-Server OAuth token response, as shown in the Zoom plugin's authentication-flows guide, is a JSON object with five fields. `access_token` holds the token, `token_type` is "bearer", `expires_in` is 3600 seconds, `scope` is a space-separated list of scopes, and `api_url` is "https://api.zoom.us". The guide's sample looks like this:

```json
{
  "access_token": "eyJhbGciOiJIUzI1NiJ9...",
  "token_type": "bearer",
  "expires_in": 3600,
  "scope": "meeting:read meeting:write user:read",
  "api_url": "https://api.zoom.us"
}
```